`refs/heads/agent/` is an example of a `git.allowed_push_refs` entry that ends in `/`. In self-hosted Claude Managed Agents, such an entry covers every branch under it.

```yaml
git:
  allowed_hostnames:
    - github.com
  allowed_push_refs:
    - refs/heads/agent/
```

With these settings, an agent's push to `agent/fix-tests` is allowed and a push to `main` is not. Each covered branch can also be force pushed, which can erase its history, unless the Git host blocks force pushes to it.